Two Claude Managed Agents sessions can name the same vault (a per-user collection of credentials, in beta) and meet different outcomes. The first was started in the morning and continues to run through the afternoon. The second is set up that afternoon with the same ID in `vault_ids`, and it fails. This split is what happens when the vault is retired between the two: running sessions carry on, and future sessions that reference it fail. The operation responsible is archiving the vault.